**Can I use AI for Science credits to fine-tune Claude on my lab's data?**

No. Finetuning, meaning further training a model on your own data, isn't covered by Anthropic's AI for Science Program. Anthropic says it does not currently provide finetuning access via an API. Finetuning access to Claude models exists in preview mode through AWS Bedrock, but that route falls outside the program, so your credits won't pay for it. What the credits do cover is API use of Claude's standard model suite. If your proposal depends on finetuning, reshape the application around tasks that the standard models can handle through the API.